Five periods frame household performance in a client review prep document: QTD (quarter to date), YTD (year to date), 1-year, 3-year and since inception. Each is set against a blended benchmark, and the heading says net or gross of fees according to how the platform reports the numbers. Following entries show the top contributors and detractors, positions by account, target and current allocation with the drift between them, cash and flows, and unrealized and realized gain or loss. Together they form Portfolio Review in the `/pre-meeting` template of Anthropic's Claude for Financial Advisors plugin.